**Decision guide: designing data access on an MCP server**

Three questions settle how to expose something from a Model Context Protocol (MCP) server.

**Does the client need information, or does it need something done?** Choose a tool when an action has to be performed. Choose a resource when the client only has to fetch data. A resource plays the role that a GET request handler plays in a typical HTTP server, which makes it a fit for features like file browsing and document mentions.

**Does the request need a parameter?** If the address is always the same, use a direct resource, whose URI is static, as in `docs://documents`. Direct resources serve static data. If the client must say which item it wants, use a templated resource, whose URI includes parameters, as in `docs://documents/{doc_id}`.

**What format comes back?** Resources can return strings, JSON, binary or any other data. In the MCP Python SDK, the `mime_type` parameter of `@mcp.resource()` hints at the format for clients. Use `application/json` for structured JSON, `text/plain` for plain text, or another valid MIME type for other formats.

A mention feature, in which users type `@document_name` to reference a file, shows all three answers:

| Need | Type | URI | `mime_type` |
|---|---|---|---|
| List all documents for autocomplete when the user types `@` | Direct resource | `docs://documents` | `application/json` |
| Fetch the mentioned document on submit, to inject into the prompt sent to Claude | Templated resource | `docs://documents/{doc_id}` | `text/plain` |

Both needs retrieve information, so both are resources and neither is a tool.